If claude.ai refuses to let you remove a Claude Tag channel in its administrative settings, the same cause may explain a refused channel setup or a refused attempt to disconnect a Slack workspace. All three are kinds of manual change that one organization setting blocks, allowing for the exceptions in its rules. For Claude Enterprise organizations on the beta Claude Tag API, that setting is Claude Tag read-only mode, and an owner can check it in claude.ai.